**I'm wrapping everything invite-related for Claude Enterprise in a small client library. What's the full list of operations, and which permission goes with each?**

The Admin API offers four invite endpoints under `https://api.anthropic.com`, each called with an Enterprise Admin API key:

| Operation | Request | Scope |
| --- | --- | --- |
| Create | `POST /v1/organizations/invites` | `write:members` |
| List | `GET /v1/organizations/invites` | `read:members` |
| Get one | `GET /v1/organizations/invites/{invite_id}` | `read:members` |
| Withdraw | `DELETE /v1/organizations/invites/{invite_id}` | `write:members` |

Reads take the read scope, and anything that sends or cancels an invite takes the write scope. Creating an invite also needs `write:rbac_groups` when the role is `managed` or when you attach groups. A key with the read-only `read:org_audit` scope can call the two `GET` endpoints as well.